The attorney brief in the `termination-review` skill of Anthropic's employment-legal plugin (claude-for-legal repository) is what a non-lawyer receives when no attorney has yet reviewed the termination. It lists the employee, jurisdiction, reason and planned date, followed by every high-risk flag in detail. Jurisdiction findings on final pay, PTO, required notices and mass-layoff rules come with where they were cited from. The brief then gives the severance and release analysis, including OWBPA/older-worker-protection angles, the open questions, what could go wrong (the claim theory the fact pattern supports), and what to ask the attorney.